Teams running on Claude Platform on AWS should skip the legacy Usage and Cost API when they need to know how much they consumed and spent. That means not building on its usage report endpoint (`/v1/organizations/usage_report/messages`) or its cost report endpoint (`/v1/organizations/cost_report`). The API to call in their place is the Usage and Cost Analytics API, currently in beta.